**Current-turn-only thinking retention and its cost to the prompt cache**

"Keeps only the turn in progress" is the default thinking behavior of Claude Haiku 4.5 and, on platforms that still serve them, Claude Sonnet 4.5, Claude Opus 4.1, Claude Opus 4 and Claude Sonnet 4. Thinking blocks hold Claude's reasoning from earlier responses. On these models, any user message other than a tool result makes the Claude API remove every earlier thinking block. The prompt cache then stops matching at the first block that was removed, and the miss runs from there onward. Thinking block clearing can change this default.